**How to search past chats in Claude, and how to limit it**

Chat search lets Claude find and reference earlier conversations. It is offered on paid plans (Pro, Max, Ultra, Team and Enterprise) on the web, Claude Desktop and Claude Mobile, and it is enabled by default once it has rolled out to an account.

**Run a search**

1. Open a chat and ask naturally, for example "What did we discuss about [topic]?" or "Let's continue where we left off with [project]."
2. Look for a tool call in the current chat. The search uses Retrieval-Augmented Generation (RAG), which retrieves relevant earlier content for Claude to work from.

Two scopes exist: all chats outside of projects, and the conversations of an individual project, where the search is limited to that specific project. An Enterprise organization that uses customer-managed encryption keys can't search past chats, because conversation content is encrypted.

**Keep one conversation out of searches**

Start a new chat outside a project and click the ghost icon in the upper right corner. This opens an incognito chat, which Claude never draws on when searching. In Team and Enterprise organizations, incognito chats don't contribute to memory or appear in members' chat histories, but owners can still get them through organizational data exports. They follow the organization's data retention policies and are retained for at least 30 days for safety purposes.

**Turn search off on the legacy memory experience**

1. Go to Settings > Your Claude, or Settings > Capabilities in the older Settings layout.
2. Find the Memory section.
3. Switch off "Search and reference chats".